Priya, a data analyst at a logistics firm, wrote a small Python program that exposes shipment lookups as Model Context Protocol (MCP) tools. Her chatbot script is meant to use those tools, but she starts the server by hand in a second terminal and has no clean way to link the two.

The MCP Python SDK (version 2.4.0 or higher, on Python 3.11 or higher) can start the server for her. She describes the command that starts it with `StdioServerParameters` and passes that object to `Client`. `Client` then launches the server as a subprocess, exchanges messages with it over stdio (standard input and output), and agrees a protocol version with it.

```python
from mcp import Client, StdioServerParameters

server_params = StdioServerParameters(command="python", args=["shipments_server.py"])
client = await exit_stack.enter_async_context(Client(server_params, mode="auto"))
```

Here `exit_stack` is an `AsyncExitStack` that holds the connection open.